Hana manages Claude for a design agency through the Admin Console. A non-Google provider has issued her a client secret for its remote asset server, and she is unsure where it belongs.

In Claude Desktop on 3P (third-party), `oauth.clientSecret` in a `managedMcpServers` entry is needed only if the provider requires a secret. The Admin Console stores only a Google Desktop-app secret (GOCSPX-…) in that field. Hana's secret goes through `oauth.clientSecretHelper`, a script that prints a JSON object with a single `clientSecret` key.

```json
"oauth": {
  "clientId": "<client-id>",
  "clientSecretHelper": "/usr/local/bin/asset-secret",
  "authorizationServer": ["https://login.example.com"]
}
```

When both are set, the helper takes priority over `clientSecret`. She includes `authorizationServer`, the list of permitted issuer URLs, because this provider requires the secret.